**`effort` in Claude Managed Agents**

In Claude Managed Agents, `effort` controls how many tokens Claude spends responding and is always on. It can be set in two places: on the agent's model object, or in a session's model override. Leaving it unset causes a default level to apply. For some models, that Managed Agents default is not the same as the default the Messages API uses.